`files.list(scope_id=session_id)` returns the artifacts of a Claude Managed Agents session. For a scheduled deployment (beta), the `session_id` comes from the latest `deployment_runs` entry. There is no need to wait for the schedule's first firing to get such a run, because a manual trigger starts one right away and doubles as the smoke test:

```
POST /v1/deployments/{id}/run
```

```python
files.list(scope_id=session_id)
```